**If I turn on bonding for my Hardware Buddy gadget, will I have to type a code every single time it reconnects to Claude? That sounds annoying.**

You won't, because reconnects skip the prompt. When a Hardware Buddy device requires LE Secure Connections bonding, the first GATT access (the first access to its Bluetooth LE characteristics) triggers the operating system's pairing flow. The desktop prompts you for the 6-digit passkey that your device displays. From then on the link is AES-CCM-encrypted. Later reconnects reuse the stored LTK, the key kept from pairing, without prompting again. A fresh passkey appears at the next pairing after you click **Forget** in the Claude desktop app and the device erases its stored bonds.